**Code review: a Python script that attaches an Azure Key Vault key**

The script below uses the Claude Platform Admin API to set up a customer-managed encryption key (CMEK). It registers an Azure Key Vault key as an external key, validates it, and attaches it to a workspace.

```python
import anthropic

client = anthropic.Anthropic()

external_key = client.organization.external_keys.create(
    display_name="<friendly-name>",
    geo="us",
    provider_config={
        "type": "azure",
        "vault_uri": "https://<vault-name>.vault.azure.net/",
        "key_name": "<key-name>",
        "tenant_id": "<tenant-id>",
    },
)

validation = client.organization.external_keys.validate(external_key.id)

client.organization.workspaces.update(
    "<workspace-id>", external_key_id=external_key.id
)
```

**What is right.** The Azure configuration is complete: `vault_uri`, `key_name`, and `tenant_id`, which is the tenant ID of the vault. The calls follow the create, validate, attach order.

**Change requested: read the validation result.** The script stores `validation` and never looks at it. Validation reports its outcome in `status`, and when that value is `failure`, `error` explains the cause. A passing response is `{"type": "external_key_validation", "status": "success", "error": null}`. Guard the attach call and print the result:

```python
if validation.status != "success":
    raise SystemExit(f"error: {validation.error}")

workspace = client.organization.workspaces.update(
    "<workspace-id>", external_key_id=external_key.id
)
print(f"external_key_id: {workspace.external_key_id}")
```

**Why the guard matters.** There is no way to undo attaching a key to a workspace. Anthropic also can't recover the data that the key protects if the key is deleted, so whoever manages the vault should know that this key is in use.

**Question for the author.** Which workspace will replace `<workspace-id>`? The value should be an ID starting with `wrkspc_`, for a workspace that retains data. A new workspace is the better choice, since data that a workspace already holds stays under Anthropic's key.